`workspace:manage_tunnels` is the Workload Identity Federation OAuth scope for the MCP tunnels API on Claude Platform. A token minted under a rule with this scope can create, list, get, and archive tunnels. It can also register and archive CA certificates, and reveal and rotate the tunnel token. When a rule is created from the Claude Console's create-tunnel modal window, the modal locks this scope.